A nightly job tags thousands of museum catalogue entries through the Claude API. Its single catch-all handler retries every failure, so a request with a mistyped model ID gets resent although it cannot succeed.

The Claude API SDKs define a distinct exception class per HTTP status, and one broad handler discards that information. The fix is a chain of `catch`, `except` or `rescue` clauses ordered from the most specific subclass to the base class. Each category that needs different treatment gets its own clause:

- Retryable: 429, statuses of 500 and above, and network failures.
- Non-retryable: other 4xx errors, including the 404 from a bad model ID.

A 429 caused by a monthly spend cap is the exception and is not retryable. This chain shape applies in Python, TypeScript, Ruby, Java, C# and PHP, which is every SDK except Go and Rust.